`strictPluginOnlyCustomization`, a key in Claude Code managed settings (the policy an organization deploys to developer machines), takes a boolean or an array of surfaces to lock. On Claude Code v2.1.282 or later, a value that is neither a boolean nor an array is treated as `true`, which locks all four surfaces. An array entry that the running version doesn't recognize as a surface locks nothing, and a status note counts such entries so that administrators can check them for typos.